# Why a Connected Drive Is Not Presumed to Be the Owner's

Anthropic's Small Business plugin, kept in the GitHub repository anthropics/knowledge-work-plugins, gives Claude 44 skills for finance, sales, marketing, operations and hiring. Skills can read from connectors, the links to outside tools such as Google Drive. A shared file, `small-business/shared/tenant-scope.md`, sets four rules for the whole plugin on one principle: a connected document store is not the business owner's by default. A document store here means Google Drive, M365, Notion or Dropbox, and a tenant is the company whose data a store holds.

The file describes the failure it prevents. The `grant-rfp-writer` skill has no opportunity-feed connector, so it falls back to Google Drive. The Drive attached to the session belongs to a different company. The skill reads that other tenant's confidential project notes and treats them as the owner's past performance. In the file's words, "Nothing in the connector says whose Drive it is."

The chain begins with the fallback, and the third rule addresses that step: a missing data connector never falls back to a document store. Without an opportunity feed, a CRM or a ledger, three options remain: web research where a public source exists, an upload, or a question to the owner. The gap never means "look in Drive for something similar."

`grant-rfp-writer`, which draws past submissions from Drive or M365, is the first skill the rules govern. Eight others link the same four rules at their first read: `proposal-builder`, `contract-review`, `job-post-builder`, `hiring-screener`, `inbox-manager`, `speed-to-lead`, `outreach-composer` and `invoice-chase`.